Inside an escape room, players wait for a hidden drawer to pop open. The game master approved the agent's request on her tablet seconds ago, but the latch, wired to the venue's own controller code, has not moved.

That latch is a custom tool in Claude Managed Agents (beta, under `client.beta` in the TypeScript SDK), and its calls arrive as `agent.custom_tool_use` events. When one carries `evaluated_permission === 'ask'`, the client answers with a `user.tool_confirmation` event. Sending `result: 'allow'` grants permission and does nothing further. Running an allowed custom tool call remains the client's job.

The tablet's backend therefore has two duties once the game master taps yes. It sends the confirmation with `tool_use_id: event.id`, and it then triggers the controller itself. The session also awaits the outcome, which the client reports with a `user.custom_tool_result` event.